# Glossary: Client-Side Tool Terms in Claude Managed Agents (Python SDK)

**Custom tool.** A tool whose code lives in the developer's application. The session asks for the call, and the client does the work and reports back.

**`agent.custom_tool_use`.** The event through which a session makes that request. Its `name` and `input` are the arguments for the client's own function, and its `id` (such as `sevt_abc123`) identifies the call in any reply.

**`evaluated_permission`.** The field on that event that the client has to read before executing. The value `"allow"` permits an immediate run. The value `"ask"` permits a run only once the call is approved. A denied call is never run. The first `anthropic` version with permission policies on custom tools is 2.19.0.

**`user.custom_tool_result`.** The event that carries tool output back. It consists of `type`, `custom_tool_use_id` (the `id` of the requesting event) and `content`, which is a list of blocks and not a bare string.

**`client.beta.sessions.events.send`.** The method for posting client events, whether a tool result or a `user.tool_confirmation` that approves or rejects a call. The session ID may be passed by position or by keyword, and `events` is always a list.

```python
client.beta.sessions.events.send(
    session_id=session.id,
    events=[{
        "type": "user.custom_tool_result",
        "custom_tool_use_id": "sevt_abc123",
        "content": [{"type": "text", "text": "All 42 tests passed."}],
    }],
)
```

**`client.beta.sessions.events.list`.** The polling counterpart to streaming. It returns an object whose `.data` holds the session's events. Prefer it to raw `requests` or `httpx` calls.

```python
events = client.beta.sessions.events.list(session_id=session.id)
for event in events.data:
    print(f"{event.type}: {event.id}")
```